# Code review: refreshing a Claude Platform OAuth billing token

The shell command under review refreshes a `billing:attribution` connection (one that bills a customer's Claude organization) in the Claude Platform OAuth beta. A scheduled job runs it with a refresh token that was saved once and is never updated.

```bash
curl https://auth.claude.com/v1/oauth/token \
  -H "Content-Type: application/x-www-form-urlencoded" \
  --data-urlencode "grant_type=refresh_token" \
  --data-urlencode "refresh_token=$REFRESH_TOKEN" \
  --data-urlencode "scope=billing:attribution offline_access" \
  --data-urlencode "client_id=$CLIENT_ID" \
  --data-urlencode "client_assertion_type=urn:ietf:params:oauth:client-assertion-type:jwt-bearer" \
  --data-urlencode "client_assertion=$CLIENT_ASSERTION"
```

**Delete the `scope` line.** Refreshing a billing connection must not include that parameter, and the token endpoint answers `invalid_scope` if it does. The rest is right: the grant type, the refresh token, and the three client authentication parameters.

**Store the new refresh token every time.** A refresh token is good for one use. The response contains a new `refresh_token` that takes the place of the one just sent, so the job must overwrite its saved value.

**The stale value does real damage.** Sending a replaced refresh token again more than 30 seconds later revokes every token of the connection, and the current access token goes with them. Once the `scope` line is removed and a refresh succeeds, a later run with the original value would trigger this.

**Handle customers with no refresh token.** The app receives one only when the customer approved `offline_access`, a scope that a billing connection requests solely alongside `billing:attribution`. The job should skip connections that lack it.

**Don't assume endless renewal.** The refresh token's limit is up to 1 year from the code exchange, and rotation does not move that date. Access tokens last up to 1 hour. Take the actual deadlines from `refresh_token_expires_in` and `expires_in`, which override those general figures.